Asking an AI agent about an org, its apps or its releases, having it act to move a mobile release forward, working with Build Distro builds and buckets, and handling team and organization management in Runway are all possible through one integration. These capabilities, which cover both looking things up and taking actions, come from the Runway (runway.team) connector for Claude.